# Troubleshooting: 400 errors after switching to a Fable model

**Symptom.** An application that calls the Claude API is pointed at Fable 5, 5.1 or 5.2 and starts receiving 400 responses.

**Check 1: does every request fail?** Look for this `invalid_request_error` message:

```
In order to access this model, your organization or workspace must have data retention enabled.
```

Fable 5/5.1/5.2 and Mythos 5/5.1/5.2 require 30 days of data retention. When the organization or workspace is set to zero data retention (ZDR), or to anything shorter than 30 days, even a perfectly valid payload is refused. ZDR works with these models only if Anthropic expressly authorizes it. Inspect the retention configuration first, before spending time on the request body.

**Check 2: is thinking explicitly disabled?** Opus 4.8 and 4.7 accept `thinking: {type: "disabled"}`, so code carried over from them may still send it. The Fable and Mythos versions listed above answer 400 whatever the effort level. Remove the `thinking` parameter altogether.

**Check 3: is there a thinking budget?** The form `thinking: {type: "enabled", budget_tokens: N}` is removed on Fable 5/5.1/5.2, as it is on Claude Opus 5.6, 5.5 and 5, Claude Sonnet 5.6, and Opus 4.8 and 4.7. Replace it:

```json
{"thinking": {"type": "adaptive"}}
```

**Check 4: is a tool call being forced?** The `tool_choice` values `{type: "any"}` and `{type: "tool", name: ...}` force tool use. Claude Fable 5.2 and 5.1 reject both with `tool_choice: type "tool" and "any" are not supported for this model.` Claude Mythos 5.2/5.1, Claude Opus 5.6/5.5 and Claude Sonnet 5.6/5.5 do the same, and the error appears on `count_tokens` and Batches as well. Send `{type: "auto"}`, ask for the tool in the prompt and add `strict: true` for schema-valid arguments, or use structured outputs.